Pairing over a video call, two developers at a museum-ticket kiosk vendor are connecting their prompt-approval service to Claude. One reads out a warning that prompts aren't being inspected yet and wonders whether something broke.

Nothing did. On the settings page for Inference hooks, the Claude Enterprise feature that holds prompts and tool calls for an AI security server's verdict, that warning stays until an endpoint is saved. For the same reason, **Enforce verdicts** remains off and carries a **Requires endpoint** badge.

The next move is to click **Configure**, which opens the **Set up endpoint** dialog box. On this first pass it has a single field, **Endpoint URL**, and it takes only `https://` URLs. Clicking **Next** saves it, and the button then reads **Edit**. Custom request headers and failure handling aren't missing; they are set in later steps.